With `user.tool_confirmation`, an application gives a Claude Managed Agents session its verdict, approve or deny, on a tool call that has paused for approval. Two settings lead to such a pause. One is `always_ask`. The other is `auto`, in the case where the server reached no determination about the call. The confirmation is sent like any other session event, through `POST /v1/sessions/{id}/events`.